A conversation does not have to stand still while its older messages are summarized. An application calling the Claude API can ask for the summary in one request and keep answering the user through other requests that still carry the full history. Only when the summary block comes back does the application substitute it for the messages it covers. This differs from the standard compaction loop, where the next turn waits on the compaction response. Claude Platform calls the non-waiting approach background compaction, or async compaction, and offers it in beta on select models.